A controller who has just joined a crypto trading firm wants to know which automatic consolidations of small ledger entries already exist before she proposes new ones. In TRES Finance these are rollup rules, which collapse repetitive sub-transactions into one entry per day or month. The tres-rollup-rules skill, part of the TRES Finance plugin for Claude Code, has Claude list them with this GraphQL query through the TRES Finance MCP connector:

```graphql
query ListRollupRules($limit: Int, $offset: Int, $status_In: [String]) {
  subTransactionRollupRule(limit: $limit, offset: $offset, status_In: $status_In) {
    totalCount
    results { id name interval startDate endDate nextActivationDate status rule }
  }
}
```

The first call uses the variables `{"limit": 50, "offset": 0}`. If `totalCount` is greater than 50, Claude paginates to reach the remaining rules. When the controller wants only the active ones, Claude adds a status filter, whose values are title-case: `status_In: ["Active"]`.